**Q: I assumed Claude Code runs hooks one after another in file order. I have about 20 prompt hooks on one event. Will the last ones time out while they wait?**

The hooks that match an event run in parallel, not in sequence. There is one limit: if more than 12 of the matching hooks are prompt hooks (`type: "prompt"`) or agent hooks (`type: "agent"`), 12 of those run at once and the rest start as running ones finish.

With 20 prompt hooks, 12 begin right away and the other 8 wait for a free slot. Waiting doesn't use up their time, because each waiting hook's `timeout` starts counting only when that hook starts.